**Why do only some startup failures give me a result message?**

*I thought the TypeScript Agent SDK always delivered `startup_failure_reason` when Claude Code refuses to start, but some failures just exit.*

It isn't delivered for every failure by default. To receive the startup failure result for every `SDKStartupFailureReason` value, set `CLAUDE_CODE_STARTUP_FAILURE_RESULTS` to `1` in the `env` option:

```typescript
import { query } from "@anthropic-ai/claude-agent-sdk";

for await (const message of query({
  prompt: "Hello",
  options: {
    env: { ...process.env, CLAUDE_CODE_STARTUP_FAILURE_RESULTS: "1" },
  },
})) {
  if ("startup_failure_reason" in message) {
    console.log(message.startup_failure_reason);
  }
}
```

With the variable unset, you still receive the result for some values. In that setup, check stderr and the exit code to detect a startup failure. The `startup_failure_reason` field, which names why Claude Code refused to start, sits on an `error_during_execution` result and requires Agent SDK v0.3.274 or later.